Suppose the session reviews in a self-hosted Claude Managed Agents deployment cost more than the team wants to pay. The cost comes from risk detection checks calling Claude Haiku 5.5 through the server's inference provider for every review. The setting to adjust is the set of agents under review: an administrator controls risk detection spend by selecting fewer agents.